**Q: Threads pile up in my Slack channel and I lose track of which ones died. Can Claude Tag give me a regular roundup?**

Schedule a weekly status digest by posting this in the channel:

```text
@Claude every Friday at 3pm Pacific, post a digest of this channel: what closed this week, what's still open, and what hasn't moved in five days. Skip anything with a ✅ reaction.
```

The concrete threshold, five days without movement, is what makes stalled work show up without you asking for it. When you consider something done, react ✅ to it and the digest drops it. Keep the timezone in the message, as "Pacific" does here, because Claude Tag schedules run in UTC.